MCP clients, the applications that connect to Model Context Protocol (MCP) servers, can be built with every official MCP SDK. A client made this way can connect to any MCP server. The capability is shared by the SDKs for TypeScript, Python, C#, Go, Rust, Ruby, Swift, Java, PHP and Kotlin. Because SDKs adopt new protocol revisions on separate schedules, each SDK's documentation shows which revisions it supports.